Where does a developer learn techniques for filtering content with Claude? Anthropic answers that question in a production guide that also gives best practices and extends beyond filtering to general moderation work. The guide is called content moderation, it is listed among the Claude Platform guides to common use cases, and its address is https://platform.claude.com/docs/en/about-claude/use-case-guides/content-moderation.